`CMA_iterate_fix_failing_tests.ipynb` is the entry-point notebook among the guided tutorials for Claude Managed Agents in the anthropics/claude-cookbooks repository. Claude Managed Agents is Anthropic's hosted runtime for stateful, tool-using agents. The notebook teaches a do → observe → fix loop, in which the agent works on a buggy package until its failing test suite is green. Along the way it introduces the agent, the environment and the session, as well as file mounts and the streaming event loop.